**A test that won't load**

Kwame added a new folder to the test suite for his Claude Code deployment-checklist plugin. He wrote only the request, planning to read Claude's answer himself and decide later how to score it. The case fails to load.

In `claude plugin eval` (Claude Code v2.1.269 or later), every case must have at least one grader, which is a pass/fail check on what Claude produced. A case lacking one fails to load. There are two places to define a grader: a `graders/<name>.md` file inside the case directory, or a `graders:` entry in the case's `case.yaml`.

Kwame can create `graders/criteria.md` and fill in a rubric for a judge model:

```markdown
---
type: llm
---

PASS if <what a correct response contains>.
FAIL if <what a wrong or missing response looks like>.
```

An `llm` grader makes judge calls that count against his usage or bill.